**What is this "Install as app" thing Claude added?**

"Install as app" is a feature that Anthropic announced on November 24, 2026. It lets people use Claude artifacts to create, run, and share desktop apps. Artifacts are work outputs made with Claude, such as a chart or a webpage, and the feature turns one of them into an app for a Mac or Windows computer. At the time of the announcement, it was rolling out in beta in Claude for Mac and Windows.